A backend developer, Tomasz, has built one question-answering agent per city. He is now writing a chain of `if` statements that looks for a city name in the question and calls the matching agent by hand.

He can drop that chain. In the Claude Cookbook notebook "Multi-document agents" (March 2, 2024), which uses LlamaIndex in Python with Claude Opus 5.5 (`claude-opus-5-5`), the whole system is queried through one call on the top-level query engine. That engine sits over `objects`, a list of `IndexNode` entries that each link to one city's `ReActAgent` (a tool-calling agent), and it chooses the agent for the question.

```python
vector_index = VectorStoreIndex(objects=objects)
query_engine = vector_index.as_query_engine(similarity_top_k=1, verbose=True)

response = query_engine.query("Who and when was Houston founded?")
answer = response.response
```

The call names neither an agent nor a tool. The final answer text is in `response.response`, which is the value Tomasz passes on to his application.